Cognition, the maker of the AI software engineer Devin, has a feedback loop with Anthropic that goes both ways, according to its co-founder and CPO Walden Yan. In one direction, Anthropic has sent engineers to work with Cognition on trying new capabilities with models. In the other, Cognition gave feedback and sent many examples, and Yan said in a Q&A with Anthropic that this did improve future models.